Guests at a hotel chain chat with a Claude Fable 5.2 concierge that should lose its room-service function at checkout and gain a lost-property one. The chain runs it on Claude Platform on AWS in some regions and Microsoft Foundry in others, and the developer needs to know what to send on each.

Mid-conversation tool changes, a beta feature, fit the job. The code adds or removes tools in a `role: "system"` message and leaves `tools` untouched, which keeps the history append-only as the API's prefix check requires.

One header serves both regions. `inline-tools-2026-09-15` is the beta header for the Claude API, Claude Platform on AWS, Claude Models on Google Cloud (Anthropic managed), and Microsoft Foundry. A second header, `mid-conversation-tool-changes-2026-07-01`, works for changes that name a tool by reference, and only on the platforms that support it.